**`claudeCode.enableReopenClosedSessionShortcut` in the Claude Code VS Code extension**

`claudeCode.enableReopenClosedSessionShortcut` configured a keyboard shortcut that Claude Code 2.1.139 brought to VS Code on May 11, 2026. The shortcut was Cmd/Ctrl+Shift+T, and pressing it reopened the session tab that had been closed most recently. This change was listed for the VS Code extension specifically.